Tests that import a program's internals die along with the old language in a migration. For that case the Claude Code Migration Kit supplies `prompts/00b-judge-setup.md`, which builds a portable parity harness; before translation starts, the harness has to be checked against both the original and intentionally broken code. A suite that exercises the public surface, or is written in a third language, can instead be kept and taken to Step 6 (match behavior). Either one is what the kit calls the judge, and it must exist before Step 1: "No judge, no exit condition."